# Which Field Holds What in an MCP App Server?

A JavaScript MCP server that offers an MCP App, meaning interactive UI rendered inside a Claude conversation, spreads its information over a tool result and a UI resource. This guide uses the quickstart's `roll_dice` tool, built on the `1.x` line of `@modelcontextprotocol/ext-apps`, to show where each item goes.

**You have data for the UI to draw.** Put it in the tool result's `structuredContent`. The dice tool returns `{ sides, count, rolls, total }` there.

**You need hosts without UI support to keep working.** Keep `content` in the same result. The dice tool returns a text summary of the roll, which text-only hosts read. A tool with an MCP App returns both fields rather than choosing one.

**You have the HTML itself.** It belongs in `text` on an entry of the `contents` array that the `registerAppResource` callback returns.

**You must declare the type.** Set `mimeType` on that entry to `RESOURCE_MIME_TYPE`, the SDK's export for the required `text/html;profile=mcp-app`.

**You have UI metadata such as a content security policy.** It goes in the entry's `_meta`.

**You need an address for the UI.** Use the `ui://` scheme, define it once, and reference the constant everywhere. `DICE_HTML` below is the markup string:

```js
const DICE_UI = 'ui://quickstart/dice';

// 1. in the config passed to registerAppTool:
//    _meta: { ui: { resourceUri: DICE_UI } }

// 2. as the third argument, and 3. as the entry's uri:
registerAppResource(server, 'Dice view', DICE_UI, { description: 'Interactive view for roll_dice' }, async () => ({
  contents: [{
    uri: DICE_UI,
    mimeType: RESOURCE_MIME_TYPE,
    text: DICE_HTML,
    _meta: { ui: { csp: { resourceDomains: ['https://unpkg.com'] } } },
  }],
}));
```

Two different `_meta` objects appear here. The tool's `_meta` points at the resource, and the content entry's `_meta` configures the sandbox that renders it.